**Prompt caching across two models: the fallback credit mechanism**

A conversation cached on one Claude model is cheap to reread on that model. The economics change if the model refuses and the application retries on a second model, called the fallback model. Without help, the retry pays cache write prices for a prompt that the application had already paid to cache once. Fallback credit, a beta feature of Claude Platform (beta header value `fallback-credit-2026-07-01`), removes that second payment. A refusal can carry a credit token, and a retry that redeems it has the previously cached tokens charged at the fallback model's cache read price. The feature itself costs nothing.

The adjustment is an accounting one. In the retry's `usage` object, `cache_creation_input_tokens` falls and `cache_read_input_tokens` rises by an identical number. The physical work is unchanged: the fallback model's cache is written as usual, and the following turn on that model can read from it.

Two rules define the scope of the calculation. The cache is valued at the 5-minute write price. Every part of the retry other than the credited tokens is charged at ordinary model prices.

One pair of models shows the size of the effect. Take 100,000 tokens that Claude Opus 5.5 read from cache before refusing, and a retry on Claude Opus 4.8 that counts the prompt identically. Lacking a token, the retry treats them as 5-minute cache writes at $6.25 per million, or $0.625 in USD. Carrying the token, it treats them as cache reads at $0.50 per million, or $0.05. Cache read prices vary from model to model, so these figures describe Claude Opus 4.8 as the fallback model and can't be reused for another one.